An associate at a small advisory firm has seen AI-generated Word files come out with black table backgrounds and missing footers. Before she relies on company one-pagers from the partner-built S&P Global plugin in the anthropics/financial-services GitHub repository, she wants to know what keeps the formatting steady.

The plugin's tear-sheet skill handles this with a firm rule for Claude: "You MUST use these exact functions to create document elements. Do NOT write custom docx-js styling code." docx-js is the Node library that builds the Word document. Claude is to copy five fixed component functions into the Node script it generates and call them. The skill also has a Style Configuration written in prose, covering colors, fonts and layout, but that prose "remains as documentation; these functions are the enforcement mechanism." Black background tables and missing footers are both among the problems the skill says the functions eliminate.